**Requests to Anthropic that relate to an NCMEC report**

Some investigations are tied to an NCMEC report and others are not. When an authorized law enforcement agent emails Anthropic for records in an official investigation that does have such a report, the message should cite the report's identifier. Anthropic lists this item as the NCMEC report identifier and marks it "if applicable", so a request about a matter with no such identifier has nothing to supply for it.